Felix, a release manager, ran an example script hoping it would exercise his team's Claude Code slash command with different inputs. It finished with only printed text, and he wonders whether anything was tested.

Nothing was. `test-command-arguments.sh`, from `testing-strategies.md` in the command-development skill of the plugin-dev plugin (Anthropic's claude-plugins-official repository), doesn't run the slash command. It takes the command name as `$1` and prints four cases with expected results: no arguments, a single argument, multiple arguments and special characters. Each is marked "Manual test required". The second case looks like this:

```bash
echo "Test 2: Single argument"
echo "  Command: /$COMMAND test-value"
echo "  Expected: 'test-value' appears in output"
echo "  Manual test required"
```

Felix treats the output as a checklist, typing each printed command into Claude Code himself. The no-arguments case carries the placeholder "[describe expected behavior]" for him to fill in.